A developer prototyping a real-estate listing writer has only ever typed sentences to Claude and read sentences back. When he starts inspecting precisely what goes in and comes out, he meets measurements in a unit that matches neither his word count nor his character count.

That unit is the token, the smallest individual unit of a language model. Text given to Claude starts as a series of characters, which is encoded into a series of tokens for the model to process. Someone working at the text level typically never sees this step, which explains why it went unnoticed during prototyping. Tokens become relevant once a model's exact inputs and outputs are under examination, as they now are for his listings. To learn how many tokens a listing prompt contains, he can use token counting with his chosen Claude model.